**Four Zoom meeting events and how they are routed**

Four webhook events cover a meeting's start, its end and its participants' arrivals and departures: `meeting.started`, `meeting.ended`, `meeting.participant_joined` and `meeting.participant_left`. Routing them takes the `event` name and `payload` from the request body, plus a meeting ID obtained as `String(payload.object.id)`. Each of the four has its own handler, and an event outside the list only produces an "Unhandled event" log line. The `switch` statement that does this routing is in the `/webhooks/zoom` endpoint of "Meeting Details with Event Subscription", a use case in the partner-built Zoom plugin in anthropics/knowledge-work-plugins.